# Code review: a Claude Code mod that loses its prompts after a Stop

The mod under review submits a prompt from a background job through the mods API and ignores the result:

```javascript
await $.prompt.submit({ text })
```

**A dropped prompt goes unnoticed.** If the user stops the turn while the prompt is queued, the call resolves with `{ drop: 'the prompt was removed from the queue before it ran' }`. A queued `$.command.run` rejects instead, with `the command was removed from the queue before it ran` in the message. Nothing repeats either call for you.

**`claude -p` runs and Agent SDK sessions refuse calls too.** There, `$.prompt.submit` resolves with `{ drop: '<reason>' }`, `$.agent.spawn` with `{ deny: '<reason>' }`, and `$.command.run` rejects with an error ending in the reason. After an interruption such as the SDK's `interrupt()`, the reason is `the session was stopped and nobody has sent input since`, and a retry from `turn.complete` works after the next message from the user or the SDK application.

Suggested change, with `pendingText` and `submitPrompt` above `register` and the hook inside it:

```javascript
let pendingText = null

async function submitPrompt($, text) {
  let reason
  try {
    const result = await $.prompt.submit({ text })
    reason = result?.drop ?? ''
  } catch (error) {
    reason = String(error?.message ?? error)
  }
  if (reason.includes('the session was stopped and nobody has sent input since') ||
      reason.includes('was removed from the queue before it ran')) {
    pendingText = text
  }
}

on('turn.complete', async ($, e, next) => {
  if (pendingText !== null) {
    const text = pendingText
    pendingText = null
    submitPrompt($, text) // not awaited
  }
  return next(e)
})
```

**The mod's shell commands need a retry as well.** From Claude Code v2.1.304, a foreground Bash or PowerShell command from `$.tool.call` that was running at the Stop and times out before the next input is stopped, not backgrounded. Look for `isError` and the output line `Ended instead of moving to the background: plugins' input is held, by a Stop or by the host's limits.`, then run the command again after the user's next input.